Four tools, named `read_thread`, `list_thread_assets`, `create_asset_download` and `import-claude-dashboard-from-url`, make up the tool list of one plugin in the Claude marketplace. That plugin sends a Claude dashboard to Perplexity to be rebuilt in a new thread, and it lets the user read the thread, see the files produced and get download links from Claude. Its name is Perplexity Computer.